**No need to send a nudge**

Marcus, a freelance web developer, gives Claude Code a long job: refactor a checkout page, then compare it with the mockups in his design tool. The design integration is slow to connect, so he sits by the keyboard planning to type "it's ready now" once it comes up.

With tool search enabled, which is the default in Claude Code, that extra message isn't needed. Tool search lets Claude search for tools offered by Model Context Protocol (MCP) servers. When a server finishes connecting while Claude is working, Claude Code lists that server's tool names to Claude on its next request in the same turn. Claude can then search for and call the design tools without waiting for Marcus to write again, so he can step away while the refactor runs.